Substack, a self-publishing platform, is a Decagon customer that uses Decagon's Claude-powered AI agents to support its writers. Anthropic's Decagon case study names three jobs the agents do there: they assist writers with platform-specific questions, troubleshoot publishing issues, and explain monetization options. Decagon is the customer support software company that provides these agents.